An adverse-event reviewer opens a flagged case of nausea and finds that the note only said "Watch for nausea." The next flag, for chest pain, came from "No chest pain."

The clinical-note-extract skill in Anthropic's anthropics/healthcare repository catalogs this as assertion flattening, failure mode 5. An assertion is what the note claims about a finding, and flattening loses it. The catalog's examples include those two phrases extracted as present, "Mother had breast cancer" extracted as the patient having breast cancer, and "Started on lisinopril for hypertension" extracted as hypertension caused by lisinopril.

Rule 6, classify assertion, prevents it. Findings carry three independent axes: `presence` (present/absent/possible), `temporality` (current/historical/hypothetical) and `experiencer` (patient/family_member/other). The reviewer can then filter on those fields instead of treating every mention as a current patient finding.